**We use message threads in Microsoft Foundry and would rather not maintain summarization code. Is there a server-side option?**

There is: compaction at a token threshold, where the API writes the summary once the conversation reaches a set size in tokens. A message thread (beta) accepts one form of the `compact_20260112` edit on Claude in Microsoft Foundry, the Claude API, and Claude Platform on AWS. Compaction on demand is a separate feature and isn't available with message threads. Because a thread is append-only, compacting still means starting a new thread from the summary. On a platform outside those three, write the summary in your code and send it in a new create request with `system` and `tools`.